# How to cap one repository's spend on Claude Code Review or PR Steward

An Owner can give a repository its own monthly spend limit. Claude Code Review and PR Steward, which can push fixes to pull requests, each have a separate limit, and you can set one of them or both. The organization's other limits stay in force alongside.

1. Open **Organization settings > Claude Ship** (claude.ai/admin-settings/claude-ship#code-review) and click **Edit** beside the repository.
2. Find the **Monthly spend limit** row and click **Add limit** or **Change**.
3. Type an amount in the **Code review** field or the **Steward** field.
4. Click **Save**.

Amounts are US dollars at list price, before discounts. Spend against the limit resets on the first of each month (UTC).

**Setting a default for every repository.** Below the **Repositories** table is a row named **Monthly spend limit per repository**. The amount entered there is given in full to each repository, not split among them. A limit saved on a specific repository takes precedence over this default.

**Removing a limit.** Clear the repository's field and click **Save**. If a default exists, the repository falls back to it.

**What to expect at the cap.** Code Review skips paid reviews as soon as the remainder is too small for one. PR Steward pauses or stops instead, and its spend can go past the limit before that happens.